Two organizational conditions explain why some sessions may be absent from a Compliance API transcript export. Where only Cowork and Claude Code local sessions come back, and their data is stored for just 30 days, the behavior matches an organization that has HIPAA readiness enabled. Where a session is excluded from the transcripts altogether, one cause is zero data retention being in effect for that session.